**I freelance and use a personal Claude Console account. A blog post says anyone can generate an Admin API key. Where's the button?**

The post is wrong for your case: an individual Claude Console account can't create an Admin API key, the `sk-ant-admin...` credential for Anthropic's organization-management API. You need an organization first.

Open the Organization settings page in the Claude Console at `platform.claude.com/settings/organization` and set one up there. After that step you're working with a Claude Console organization, which is one of the two organization types the Admin API supports (Claude Enterprise is the other). Within a Console organization, only members holding the admin role can provision an Admin API key.